"Where is my mattress? If it isn't here by Friday I might send it back." A message like this could belong to two teams at a bedding retailer, yet the help desk software assigns each ticket to exactly one queue. The developer needs Claude's answer restricted to a fixed list and a single choice.

Anthropic's example ticket routing prompt for the Claude API does both. It enumerates three valid intents, meaning the category labels, and then states the one-label rule:

```text
<intents>
<intent>Support, Feedback, Complaint</intent>
<intent>Order Tracking</intent>
<intent>Refund/Exchange</intent>
</intents>

A request may have ONLY ONE applicable intent. Only include the intent that is most applicable to the request.
```

Despite its commas, `Support, Feedback, Complaint` is one intent, so the list has three entries. For the mattress message, the prompt directs Claude to return whichever single intent applies best.